**Moving a workspace to a different bucket**, or off Enterprise Frontier Safeguards (EFS, in beta), doesn't take effect right away. After a move between two Amazon S3 buckets made in one Claude Console save or one Admin API request, new Sealed Safety Data can still go to the old bucket for a while. Such a move doesn't by itself send new data to Anthropic-managed storage. Keep the old bucket, and keep Anthropic's access to it.